**Q: I call Claude through Amazon Bedrock from Ruby. Did API key auth and the Mantle client arrive together, or do I need to watch for two different versions?**

They came in two separate releases of the Anthropic Ruby SDK, six days apart. Bedrock API key authentication arrived first, in version 1.27.0 on 2026-04-01. The Bedrock Mantle client was created in version 1.30.0 on 2026-04-07. So a Ruby project on 1.27.0, 1.28.0 or 1.29.0 has Bedrock API key auth but predates the Mantle client. If you only want to authenticate to Bedrock with an API key, 1.27.0 is the first release with it. If you want the Bedrock Mantle client, 1.30.0 is the first release with it, and it is later than the API key release as well.